Priya runs marketing for a furniture company and has just set up a project in Claude Cowork. She already knows where some of her company's brand documents are kept and which platforms she wants enabled, and she would like to record that for this project.

Tribe AI's Brand Voice plugin, a partner-built plugin for Claude Cowork in the anthropics/knowledge-work-plugins repository, handles this with per-project settings. The plugin ships a template, and Priya copies it into her project:

```
settings/brand-voice.local.md.example   (the template)
.claude/brand-voice.local.md            (the copy in her project)
```

In the copy she fills in three things: her company name, the enabled platforms, and the known locations of brand materials. The copied file drops the `.example` suffix and sits in the project's `.claude/` directory.